`max_tokens` in a batch request to Claude Sonnet 5.6 has to stay at 128,000 or below, even when the `output-300k-2026-03-24` beta header is sent, because that header has no effect on this model's output limit. Longer output should be divided among several requests. Exceeding the limit doesn't block batch creation: the API accepts the batch, then gives each oversized request an `errored` result. Java and PHP call the field `maxTokens`; C# and Go call it `MaxTokens`.